Checking that modernized code matches the code it replaces can be done in several ways. One is feeding both versions identical input, whether live, recorded, or generated by Claude, and requiring identical output. Another is confirming that persisted state and wire formats round-trip between old and new. A third is leaving changes in staging for an agreed length of time and seeing no regressions in latency, alerts, or error rates. All three are candidate conditions for the "certificate," the bar each change must meet, in Anthropic's September 2026 article "How to prepare for AI-driven code modernization projects."